An online bookstore runs its catalog admin in Ruby, its search indexer in Rust and an older checkout in PHP. The lead developer wants all three to call the same model when extracting book details, and needs the spelling for each language.

Claude Opus 5.6 supports structured outputs, the Claude API feature that makes a response follow a JSON schema. Each Claude SDK names the model its own way. Ruby uses the upper-case constant `Anthropic::Model::CLAUDE_OPUS_5_6` as an argument to `client.messages.create`:

```ruby
model: Anthropic::Model::CLAUDE_OPUS_5_6,
```

Rust uses `Model::ClaudeOpus5_6` on `MessageCreateParams::builder()`, with `Model` imported from `anthropic::types::messages`:

```rust
.model(Model::ClaudeOpus5_6)
```

PHP can take the model ID as a string in `$client->messages->create()`:

```php
model: 'claude-opus-5-6',
```

The PHP string separates its parts with hyphens and matches the `model` value in a raw HTTP request, while the Ruby and Rust identifiers write the version as `5_6`.